**Three Bedrock call sites, three verdicts: a walkthrough for `anthropic` 1.x (Python)**

A repository being moved to version 1.x of the `anthropic` Python SDK constructs an Amazon Bedrock client in three places, and none of them passes `aws_region=`. Version 1.x raises `ValueError` at construction if no region can be found, so each call needs a look at what its deployment supplies. The places to search are env files, Dockerfiles, deployment manifests and AWS profile config.

The client resolves a region in this order:

1. the `aws_region=` argument;
2. the `AWS_REGION` / `AWS_DEFAULT_REGION` environment variables;
3. the region configured for the boto3 session or for `aws_profile`.

**Call site one: the web service.** It calls `AsyncAnthropicBedrock()`, and its Dockerfile sets `AWS_REGION=eu-west-1`. The second level supplies the region, so the code stays as it is.

**Call site two: the reporting script.**

```python
client = AnthropicBedrock(aws_profile="reports")
```

No region variable is set where it runs, but the profile config in the repository gives `reports` a region. Version 1.x honours the profile for region lookup, so this call also works unchanged.

**Call site three: the nightly job.** It calls `AnthropicBedrock()`, and nothing in the repository shows where a region would come from. This call is recorded as needing `aws_region=` or `AWS_REGION`, and no region is chosen on a hunch. Typing in `"us-east-1"` is tempting, because 0.x fell back to that region with a warning. That edit is right only after the job's owner confirms that it really ran on the implicit default; the host might supply a different region that the repository does not show. With that confirmation, the call becomes:

```python
client = AnthropicBedrock(aws_region="us-east-1")
```